Jonas, a backend developer, exported a variable in his shell profile to change which model judges Claude's commands. When that did nothing, he tried his personal settings file, with the same result.

Claude Desktop on 3P doesn't take the Auto mode classifier model from user-level locations. Tasks and Code sessions ignore `CLAUDE_CODE_AUTO_MODE_MODEL`, Claude Code's environment variable for this model, when it is set in a user's `~/.claude/settings.json`, a user's shell profile, the device's environment variables, or the variables that a user saves in Code. Before Claude Desktop 5.11492.0, Code sessions could use the value from the shell profile, the device's environment variables, or saved Code variables. The choice belongs in the `autoModeClassifierModel` key that Jonas's administrator sets, or in Claude Code managed settings on the device.